**Q: One bestseller brings in more than half our revenue. My guess is the growth-pulse skill marks that red. Correct?**

Correct. The growth-pulse skill in Anthropic's small-business plugin rates product concentration, the share of revenue earned by the top product. The default status is green when the top product is under 30% of revenue, yellow at 30% to 50%, and red above 50%. At the red level, the skill's thresholds file tells Claude to name the product, "because the whole trend is really that one product." The file describes these cutoffs as small-business defaults and says they should be tuned to the owner's actual targets.